An integration engineer has three plant visits booked this month and wants a rough idea of how hard each site's software will be to reach before she arrives. Anthropic's Claude for Manufacturing plugin, in the anthropics/claude-plugins-official GitHub repository, includes a file for that purpose. Its `custom-connector` skill has a reference called `known-systems.md` that maps the systems plants commonly run to access tiers, the numbered levels of the skill's access ladder for reaching a system.

The file is meant as a head start for the engineer, and it carries an instruction to "re-verify at build time". The reason given is that the landscape moves quickly: "a system that was Tier 3 last quarter may be Tier 1 now." She can plan her visits from the table, but she checks each tier again when the connector is actually built.